**What `clear_at: "next_user_message"` does**

`clear_at: "next_user_message"` on a system message tells the Claude API to clear that message at the next user message, after which Claude stops reading it. A user message containing only `tool_result` blocks counts. The setting requires the beta header `mid-conversation-system-clear-at-2026-08-21`. Clearing doesn't permit deletion from the application's history: every reminder, cleared or not, stays in `messages` unless it holds something that must be removed. On models with preserved thinking, removing or rewording a reminder makes the thinking after it invalid.